Claude Code, Anthropic's coding product, can turn issues into pull requests (PRs). According to Anthropic, it works with GitHub, GitLab and the user's command line tools to carry out four steps: reading issues, writing code, running tests and opening pull requests. Anthropic presents this as a way for developers to stop bouncing between tools.